# Lecture Notes: Finding Stability Boundaries in a Claude API Agent Request

Today's example is a coding assistant that calls the Claude API with fixed tools, fixed instructions and a conversation that lengthens with every exchange. The question is where prompt caching breakpoints should sit.

**1. Read the request the way the API renders it.** The sequence is `tools` first, `system` second, `messages` last, and the cache matches on that sequence. For this assistant, the two fixed parts lead and the growing part trails, so rendered order already agrees with stability order. Confirm this before placing any marker.

**2. Mark the boundaries.** A stability boundary is a point where content that changes rarely is followed by content that changes more often. A breakpoint is set by adding `"cache_control": {"type": "ephemeral"}` to the content block that ends the stabler part. The assistant has two such points.

The first is the end of the fixed instructions:

```json
"system": [
  {"type": "text", "text": "<assistant instructions>", "cache_control": {"type": "ephemeral"}}
]
```

The second is the end of the conversation so far, which is the final content block of the newest turn:

```
messages[-1].content[-1].cache_control = {"type": "ephemeral"}
```

**3. Follow the second marker over time.** It is set on the newest turn of each request, and the next request reuses the whole conversation up to it. Breakpoints from previous turns continue to serve as read points, which is why hits build up step by step.

**4. Audit afterward.** Once the markers are in place, inspect the prompt-building code for silent invalidators, meaning inputs that change the prefix's bytes without anyone intending it.